"Tool Call Patterns" in the plugin-dev mcp-integration tool-usage reference lists four ways for Claude Code plugin commands and agents to call MCP (Model Context Protocol) tools. Pattern 1 is the simple tool call, a single call with validation. Pattern 2 is sequential tools, which chains multiple calls. Pattern 3 is batch operations, meaning multiple calls with the same tool. Pattern 4 is error handling, which deals gracefully with failures.